**`/model` scope in Claude Code 2.1.144 and 2.1.153**

`/model`, the Claude Code command that opens the model picker, changed scope twice. In version 2.1.144 it changed the model for the current session only, and pressing `d` in the picker set a default for new sessions. Version 2.1.153 later reversed the arrangement: `/model` saves the selection as the default for new sessions, and pressing `s` switches models for the current session only.